**Telling an EKS container how to federate to the Claude API**

On the projected-token path of Workload Identity Federation, an EKS container's `env` block supplies a token location and a set of Anthropic IDs. The path of the projected token goes in `ANTHROPIC_IDENTITY_TOKEN_FILE`. The `fdrl_...` rule ID belongs in `ANTHROPIC_FEDERATION_RULE_ID`, the organization UUID in `ANTHROPIC_ORGANIZATION_ID`, and the `svac_...` ID in `ANTHROPIC_SERVICE_ACCOUNT_ID`. If the federation rule spans more than one workspace, the pod must also supply a `wrkspc_...` value:

```yaml
- name: ANTHROPIC_WORKSPACE_ID  # required when the rule covers multiple workspaces
  value: wrkspc_...
```